**How do I tell how big my agent's next Claude API request will be?**

Read the `usage` field of the response you just received and add `input_tokens` to `output_tokens`. In Python, with `response` as the last API response:

```python
total = response.usage.input_tokens + response.usage.output_tokens
```

This works because an agent's next request repeats the last request and adds Claude's reply to it. The input count covers the first part and the output count covers the second. Treat the sum as a rough size, not an exact one.

The estimate is what drives server-side compaction, the beta feature (header `compact-2026-09-04`) that swaps older messages for a summary Claude writes. Compute the total after each response, and ask for a summary once it passes a limit you set well below the context window.